A newsletter editor is skeptical that machine-written essays can carry a real argument and asks why a company selling executive bylines would trust an AI with long pieces.

Raoul Plickat, CEO and co-founder of Pressmaster, explained his company's choice in Anthropic's case study. Pressmaster, whose setup used Claude Sonnet 4.6 and Claude Opus 4.6, relies on Claude mainly for content creation "because it consistently produces outputs that feel closer to human reasoning and expression." He went on: "The depth, structure, and nuance make it particularly well-suited for thought leadership and long-form material." This is Plickat's judgment from building the product. It matters to Pressmaster because the company's offering depends on content that reads as authentically human rather than generic.